**Choosing a model provider for Ankra's AI agents**

Four kinds of model provider are available when deciding what powers Ankra's AI agents: Ankra itself, Anthropic, OpenRouter, and any OpenAI-compatible endpoint, with LiteLLM and vLLM given as examples of the last kind. Selecting the provider and model catalogue is one part of running and governing those agents. In the Ankra plugin from the Claude marketplace, the skill that handles this is `ankra-ai-agents`.